**The JSON at `https://identity.anthropic.com/users/jwks.json` has both elliptic curve and RSA entries. Should I loop through them all until one verifies?**

There's no need to guess. That URL is the `jwks_uri` for signing in with Claude, a Beta Service, and its key set serves two algorithms: P-256 elliptic curve keys for ES256 and RSA keys for RS256. Every key in the set has a `kid` and an `alg`. The header of each ID token carries the `kid` and `alg` of the key that signed it, so read those two values and use them to select the key. Fetch the keys from the discovery document's `jwks_uri` rather than hardcoding them, and accept only the algorithm that your app is set to, except during a switch.